Hyphens are the replacement for underscores in a route name on an MCP tunnel in Claude Enterprise. A wildcard certificate doesn't cover an underscore, so a route called `team_wiki` can make the proxy log `tls handshake failed` for each request. Rename it `team-wiki`. The connector URL changes along with the name, so apply the change and then add the connector with the new URL.